Suppose a rule in a Claude Approvals policy needs a shared set of approvers as just one entry in its `seats` list, next to another entry. A reference to a local can fill that single slot:

```yaml
seats: [{ count: 2, from: humans }, "@payments_owner"]
```

Single items work the same way in `paths` and in people lists. A reference can also supply the entire value of `paths`, `seats`, `verdict`, `override`, or a people list. Conditions differ in one respect: the name appears unquoted within them, as in `"pr/files_changed > @many"`. All of these forms use the `@name` syntax for values declared under `locals` in `.claude/approvals.yml`.